Batch jobs sized for 300K of output do not fit Claude Opus 5.6 or Claude Sonnet 5.6, because neither model has 300K batch output. A second missing feature on both is fast mode, which they lack unless the docs list it for them. A developer who uses fast mode with Claude Opus 5 should also note its platform limit: it runs on the Claude API and nowhere else.